A `tool_result` block answers a programmatic tool call, meaning a call that Claude's code made from the code execution container (`code_execution_20260120` or later) on the Claude API. Place it in a `user` message, set `tool_use_id` to the `id` of the `tool_use` block being answered, and put the result in `content`:

```json
{
  "role": "user",
  "content": [
    {
      "type": "tool_result",
      "tool_use_id": "toolu_abc123",
      "content": "[{\"customer_id\": \"C1\", \"revenue\": 45000, \"orders\": 23}]"
    }
  ]
}
```

The result, here a JSON string of rows, is passed back to the running code.